A QA analyst at a hotel chain must plan testing for an integration that touches most of Zoom's call center API. Time is short, and he wants to know which areas have the most calls to cover and which have almost none.

The tag index in the Zoom plugin's inventory of the Zoom Contact Center API shows this. The plugin is a partner-built Claude plugin in Anthropic's knowledge-work-plugins repository, and a tag is a named group of endpoint operations. Queues is the largest tag, with 35 operations. Users follows with 22, then Address Books and Campaigns with 21 each, and Inboxes with 18. At the other end, Messaging and SMS have only 1 operation each.

Going by operation count, he puts Queues first in his plan and gives Messaging and SMS the smallest slots.